Finding out which workspaces belong to a given organization telemetry destination takes a GET request to /v1/organizations/telemetry_destinations/{destination_id}/workspaces. The result is typed `BetaTelemetryDestinationWorkspacesPageCursor`. Anthropic's TypeScript SDK places the operation on the `workspaces` sub-resource of `telemetryDestinations`, where the destination ID is the argument that comes first. The full name of this beta method is `client.beta.organization.telemetryDestinations.workspaces.list`.

```ts
client.beta.organization.telemetryDestinations.workspaces.list(destinationID, { ...params })
// -> BetaTelemetryDestinationWorkspacesPageCursor
```